Ravi runs an operations dashboard where each agent conversation needs two labels: a workflow status and a priority. He sketched a design that attaches a list of labels to every session.

That design doesn't match the Claude Agent SDK for Python. A tag set with `tag_session()` (in `claude-agent-sdk` v0.1.51 and later) is one value, not a list. Two approaches handle multiple axes. The first packs them into one string, such as "review:urgent", and splits it when reading:

```python
from claude_agent_sdk import list_sessions, tag_session

PROJECT_DIR = "/path/to/project"
sid = list_sessions(directory=PROJECT_DIR)[0].session_id
tag_session(sid, "review:urgent", directory=PROJECT_DIR)

for s in list_sessions(directory=PROJECT_DIR):
    if s.tag and ":" in s.tag:
        status, priority = s.tag.split(":", 1)
        print(s.session_id[:8], status, priority)
```

The second keeps richer state in the application's own database, keyed on `session_id`, which suits a dashboard that may later track more fields.